**What would count as proof that Cox's AI investment paid off?**

For Eric Pace, Head of AI at Cox Communications, the proof would be the prospect-to-order agentic function that Cox was building for B2B marketing. He described it in a Q&A with Anthropic published June 25, 2026, while the work was still in progress. The function is meant to go full lifecycle against an entire segment. Pace was specific about the role of people in it: "Not with humans at the helm, but with humans auditing the right parts of the flow." Elsewhere in the same Q&A he described Cox's most ambitious piece as an agentic system that can take a whole sales segment from the first signal to a closed order.